**Java is the exception among structured outputs helpers**

The Java SDK for Claude handles unsupported schema constraints differently from most SDK helpers for structured outputs. Those helpers transform a schema, removing a constraint such as `minimum` or `maxLength` and adding it to the field's description. Java has no such transformation. Its local schema validation, the check that the SDK runs without sending a request, rejects unsupported constraints.